**Nightly, weekly and daily jobs for an agent**

A data sync that runs every night, a compliance scan that runs every week and a digest produced every day are all jobs that repeat on a fixed rhythm. Anthropic names these three as examples of recurring work suited to one Claude Managed Agents feature. That feature is the scheduled deployment, which launches an agent session on a cron schedule and was announced as a public beta on June 9, 2026.